Step 3 of Anthropic's Enterprise AI Transformation Guide for Retail is titled "Scale impact." It deals with the move from successful pilots to enterprise-wide transformation, and the guide says this move requires three things. The first is structured training programs that build genuine AI capability. The second is centers of excellence, meaning specialized AI teams, that include domain experts from merchandising, marketing and operations. The third is governance that scales with adoption while maintaining brand consistency and customer privacy.